Availability of the turn-off-thinking feature, which returns a Claude answer with no reasoning beforehand, is stable on each of these platforms:

- Claude API
- Amazon Bedrock
- Amazon Bedrock (bedrock-runtime)
- Claude Platform on AWS
- Claude Models on Google Cloud (Anthropic managed)
- Claude Models on Google Cloud (Google managed)
- Microsoft Foundry

The feature is eligible for ZDR (zero data retention). That eligibility has an exception: restrictions apply to Covered Models.